**`append`, custom prompts, output styles and CLAUDE.md in the Claude Agent SDK**

`append`, which adds text after the `claude_code` preset, and a custom prompt string both change the system prompt directly in the Claude Agent SDK. An output style, a saved set of instructions for role, tone and output format, changes the instructions Claude Code gives Claude for every response. CLAUDE.md takes another path, since the SDK injects its content into the conversation as project context. Skills, hooks and permissions likewise shape behavior outside the system prompt.